`max_tokens: 0` on the Claude API runs prefill, writes the prompt cache and returns no content, which makes it the tool for cache pre-warming. It produces an `invalid_request_error` in these cases:

- with `stream: true`
- with `thinking.type: "enabled"` (extended thinking, accepted only on Claude 4.6 and earlier models and Claude Mythos Preview)
- with `output_config.format`
- with `tool_choice` of `{"type":"tool"}` or `{"type":"any"}`
- inside a Message Batches request